"Surely something in the cluster rotates it for us," a developer at a wine importer tells a colleague. Their customs-paperwork agents were installed with Helm, and neither of them has seen a rotation happen.

Nothing rotates it in the background. The Helm charts for self-hosted Claude Managed Agents create an environment key, valid for 365 days, and keep it in a Kubernetes Secret that the dispatcher reads. The dispatcher is the component that polls the server for work. To see when that key expires, run:

```bash
kubectl -n cma describe secret cma-environment
```

One action renews it: running the server chart's `helm upgrade` command. Each run stores a new key in the Secret if the current key expires within 60 days, so a run outside that window doesn't renew it. Afterward, the dispatcher needs a restart to read the new key.